**Q: Is there a log showing which files and emails Claude was blocked from?**

There's no per-item record in Claude's audit logs. They don't include an event for each file or email blocked through sensitivity label blocking, the Enterprise plan beta that stops Claude from working with content carrying selected Microsoft Purview labels.

Configuration changes are logged, though. Your organization's audit logs record connecting or disconnecting a Microsoft Entra tenant, and adding or removing a label. You can use them to review changes to the setup, but they won't give you a list of the individual items that Claude was refused.